The CloudBees Unify MCP Server, a Claude marketplace connector that lets an AI agent run and troubleshoot workflows on the CloudBees Unify DevSecOps platform, lists seven tools whose names begin with `automation_`. They are:

- `automation_approve_manual_gate`
- `automation_jobs_list`
- `automation_pending_tasks_list`
- `automation_reject_manual_gate`
- `automation_rerun`
- `automation_stop`
- `automation_trigger_by_branch`

Two of the seven are named for manual gates, one for approval and one for rejection.